`git could write through a symbolic link in it` is part of a Claude Code error about symlinks inside a repository's `.git` folder. A symbolic link, or symlink, is a file entry that points to another file, called its target. If you turned `.git/index` or an entry in `.git/objects` into a symlink yourself, replace that link with a copy of its target. This fix applies to links that you made.